The Restream plugin for Claude gives access to audience chat from live streams. Users can read viewer chat messages, and they can download the full chat history from past broadcasts. Two tools in the plugin's marketplace tool list match these abilities:

```
list_event_chat_messages
get_event_chat_history_download_url
```

The first name refers to an event's chat messages, and the second refers to a download URL for an event's chat history.